`allowed_domains` and `allowed_hosts` are two separate lists that matter once `web_search` or `web_fetch` is enabled in Claude Managed Agents. The first belongs to the web tool, and it takes the sites when they are known in advance. The second belongs to the environment, the reusable sandbox config, and it needs those same sites whenever the environment's `networking` is `limited`. An entry in `allowed_hosts` has a side effect: the host is opened to the sandbox as well, not just to the web tool.